An operations manager at an online retailer is writing up a disputed purchase made by one of the company's software agents. Her notes keep mixing up different issues: whether the agent should have paid at all, what the seller says took place, and what can be shown now.

OnChainDiligence treats these as three questions. According to its Claude marketplace listing, it helps answer what an agent was permitted to do, what an external provider claimed happened, and what verifiable evidence establishes afterward.

The first concerns permission, and OnChainDiligence lets agents and developers inspect a proposed payment against policy that the caller supplies. The second concerns the provider's claim, which the listing says is kept explicitly separate from independently observed evidence. The third concerns proof after the fact, through signed receipts that can be retrieved and independently verified. Her write-up could use one heading for each.